**I've been coding for years, so writing small snippets isn't the draw for me. Does Learning Output Style teach anything beyond asking for code?**

It does. Besides requesting code from you, the Learning Output Style plugin for Claude Code supplies educational insights while you work. These are brief explanations on three subjects: patterns in the codebase, design decisions and implementation approaches. They appear during the coding session and are formatted in distinct insight blocks, which sets them apart from the rest of the output. The insights are an addition to the plugin's main feature, the pauses at decision points where Claude asks you to write 5-10 lines of code.